A student more than 4 weeks from the exam would ordinarily get a normal-mode plan, split into learning, drilling and review phases, from the study-plan skill in the claude-for-legal law-student plugin. Someone who wants cram mode anyway, which favors high-yield topics over full coverage and leaves gaps, can override the timing and force it. The user override for this is the `--cram` flag of `/law-student:study-plan`.

```
/law-student:study-plan --cram
```